**Python SDK: what's the quickest way to print a deployment's trigger history?**

Iterate over `client.beta.deployment_runs.list`, which returns the run records that Claude Managed Agents writes for each trigger attempt. The SDK sets the `managed-agents-2026-04-01` beta header for these calls automatically. A successful run has a `session_id` and a failed one has an `error`, so one expression covers both cases. Passing `has_error=True` narrows the list to failures, where `run.error.type` and `run.error.message` describe the problem.

```python
for run in client.beta.deployment_runs.list(deployment_id=deployment.id):
    print(run.created_at, run.session_id or run.error.type)

for run in client.beta.deployment_runs.list(deployment_id=deployment.id, has_error=True):
    print(run.created_at, run.error.type, run.error.message)
```